Server features are the part of the Model Context Protocol (MCP) data layer that enables MCP servers to provide their core functionality. They include tools for AI actions, resources for context data and prompts for interaction templates. The data layer is the JSON-RPC 2.0 based protocol that defines messages between clients and servers, and it also contains discovery, client features and utility features.